# How to move from a Claude Mythos finding to a fix

These steps draw on what Comcast and Booz Allen described after using Claude Mythos Preview through Anthropic's Project Glasswing, as reported on October 6, 2026.

**Step 1: Use precise terms.** Noopur Davis, EVP, Chief Information Security and Product Privacy Officer at Comcast, separates three things. A finding becomes a vulnerability only after validation confirms the underlying issue. A vulnerability becomes exploitable only when it can actually be exploited in the target environment.

**Step 2: Plan for volume.** Davis said discovery is becoming faster and easier and that validating the enormous volume of findings "is the new bottleneck." Brad Medairy, President of National Cybersecurity at Booz Allen, reported that one analyst reviewed eight production systems across 138 repositories in twelve days, work he said would have taken several months with a larger team without Mythos.

**Step 3: Validate against the running application.** When Claude Mythos Preview flagged an authentication vulnerability, Comcast engineers tested the finding this way and confirmed that the issue could be reached in practice.

**Step 4: Deduplicate and route.** Medairy cautioned that Mythos can create a large candidate set quickly, but that teams still need to validate findings, deduplicate systemic patterns and route issues to the right owners.

**Step 5: Trace the root cause and remediate.** Comcast's team did both. At Booz Allen, the model helped draft fixes and assemble evidence for the engineers who owned the affected systems, and the work moved from discovery to remediation faster than the team of Sahil Sanghvi, Vice President of AI Engineering, expected.

**Step 6: Check for earlier exploitation.** Comcast verified that the vulnerability had not been exploited before the fix.